What does 400,000 tokens of prompt cost under each rate on Claude Opus 5.6? As regular input at $4 per million tokens, it is $1.60. Written to the cache, it costs more: $2.00 at the 5-minute rate of $5, or $3.20 at the 1-hour rate of $8. Read back from the cache at $0.20 per million, it costs $0.08. Paying extra to write and little to read is how prompt caching is priced on this model.